**Fast mode on Opus 5.5 in the latency guide**

Fast mode speeds up output on the Claude API. In the Claude Cookbook's latency optimization guide (November 2, 2026), it was much faster on Opus 5.5 but cost twice the price, a tradeoff that put it among the levers needing further testing. Opus 5.5 entered the guide's final test only with fast mode on, at every effort. At standard speed the model was left out because it was too slow for both of the example products, a phone line and a chat agent.